**Help, I've been paying for Claude Max, but today my account says I'm on the free plan. What happened?**

If you've paid for Claude Pro, Max, or Ultra and the account shows as free, check two things.

First, you may be logged in with a different email from the one that holds the subscription. Try signing in with any other email addresses you might have used to create the paid account.

Second, your payment method may have failed, and the account was downgraded as a result. For a subscription purchased on the web, go to Settings > Billing to confirm your recent payment status, and update your payment method or billing details if needed.